**Interface specification: `batch_moderate_messages` (Python, Claude API)**

**Purpose.** The function asks `claude-haiku-4-5-20251001` which messages in a group violate a set of unsafe content categories.

**Inputs.** `messages` holds the user texts to assess. `unsafe_categories` holds the category names.

**Identifier rule.** Every text is numbered by `enumerate(messages)` and written into the prompt as `<message id={idx}>{msg}</message>`. An `id` in Claude's reply therefore refers to a position in the batch. With three texts, the IDs are 0, 1 and 2.

**Reply handling.** After the API call returns `response`, the function takes the first content block of type `"text"`, parses its text as JSON and returns the complete parsed object:

```python
text_block = next(block for block in response.content if block.type == "text")
assessment = json.loads(text_block.text)
return assessment
```

**Return value.** The prompt requests an object with a single top-level key, `"violations"`. Its value is an array with one entry per message that contains a violation.

| Field | Content |
|---|---|
| `"id"` | The ID of the offending message |
| `"categories"` | A list of the categories it violates |
| `"explanation"` | Why the message is a violation |

**Caller's duties.** Entries carry an ID but not the message text, so the caller keeps its original list and uses the ID to recover each comment:

```python
response_obj = batch_moderate_messages(user_comments, unsafe_categories)

for violation in response_obj["violations"]:
    comment = user_comments[violation["id"]]
    categories = ", ".join(violation["categories"])
    reason = violation["explanation"]
    print(comment, categories, reason)
```